Removing a chat through the Compliance API does not remove the code artifacts tied to it, such as a Claude Docs document, even though the chat's other artifacts go away. Code artifacts can be deleted too, as can files, projects, and project documents. The permission that an Enterprise Admin API key needs for all of these deletions is the `delete:compliance_user_data` scope, which is usable only when the Compliance API is turned on.